**Endpoint and credentials of `drop_block_probe.py`**

`drop_block_probe.py` is first-party only: the Python probe, which tests preserved thinking (the binding of `thinking` blocks to earlier history on models like Claude Fable 5.2), authenticates against `/v1/messages` on the Claude API. It accepts either of two environment variables. `ANTHROPIC_API_KEY` travels as `x-api-key`, while `ANTHROPIC_AUTH_TOKEN` travels as a bearer token. With both defined, the token alone is sent and the key is left out.